**Q: Am I right that Intercom claimed AI had already changed what human support reps work on, and wasn't only predicting it?**

Yes. The Claude customer case study on Intercom says the company had already seen how AI can elevate the role of support teams, enabling them to focus on strategic work instead of repetitive tasks. The AI involved is Fin, Intercom's Claude-powered customer service agent. One example in the case study is Fundrise, a real estate investment platform that implemented Fin. With routine inquiries handled by the agent, its Investor Relations team could concentrate on complex investment strategy questions rather than password resets or account statement queries.